How far back may the date picker go? A developer is adding a "Claude spend since…" control to the back office of a wedding-planning marketplace, and the picker currently emits values like `2025-11-03`.

That value feeds `starting_at` in the Usage and Cost Analytics API (beta), and it has two problems. The parameter takes an RFC 3339 timestamp carrying a UTC offset, such as `2026-09-01T00:00:00Z`, so the picker must add a time and an offset. The date is also too early. Two floors apply together: `starting_at` must be on or after January 1, 2026, and it must lie within the last 456 days. The picker's minimum is whichever floor is later. The chosen start is inclusive.

```python
from datetime import datetime, timedelta, timezone

now = datetime.now(timezone.utc)
earliest = max(
    datetime(2026, 1, 1, tzinfo=timezone.utc),
    now - timedelta(days=456),
)
```

The same rules hold for `/v1/organizations/analytics/usage` and `/v1/organizations/analytics/cost`.